A bird-watching app lets its agent query recent sightings through the app's own database function. Quiet regions return an empty string, and a database outage throws, so the developer needs a reply for both cases.

On Claude Managed Agents (beta), a client answers a custom tool call with a `user.custom_tool_result` event. It carries `custom_tool_use_id`, a `content` array and a boolean `is_error`. The TypeScript reference loop builds it this way, with `callTool` as the app's tool dispatcher:

```typescript
let text: string;
let isError = false;
try {
  text = await callTool(call.name, call.input, signal);
} catch (error) {
  text = `Tool failed: ${error}`;
  isError = true;
}
const event = {
  type: "user.custom_tool_result",
  custom_tool_use_id: call.id,
  content: [{ type: "text", text: text || "(no output)" }],
  is_error: isError
};
```

An outage reaches the agent as `Tool failed: ...` with `is_error: true`. An empty sightings result is sent as `"(no output)"`.